# Questions and answers: whom does MCP managed authorization reach?

These answers rely on two activity types in the Claude Compliance API feed (GET `/v1/compliance/activities`). `mcp_server_managed_auth_updated` records changes to a server's enterprise managed authorization (auto-connect) settings, and `mcp_server_managed_auth_token_exchanged` records attempts to obtain an access token.

**Does enabling it cover every member?**
No. When `managed_auth_enabled` is true after a change, the members authorized with an identity assertion issued on their behalf are those whose role permits it.

**Can members still sign in to the server themselves?**
A separate boolean, `individual_auth_enabled`, reports whether members may authorize the server individually, using their own sign-in and consent, after the change.

**What about people with User, Admin or Owner roles?**
Those are built-in roles, as opposed to custom ones. `built_in_roles_included` reports whether managed authorization extends to their holders in addition to members whose custom role grants it. The field describes reach and appears on every change, however built-in role access is configured.

**How does a role problem appear?**
A token-exchange activity shows `error_type` "connector_scope_not_granted" when the organization's role configuration grants no scopes on the connector. The refusal happens before an exchange is attempted.

**Can the member's own account block access?**
Yes. With Claude-issued auth, in which Claude issues the assertion, the activity can show `error_type` "identity_assertion_refused" with a user-related `error_subtype`. "email_unsupported" marks an email address with a non-ASCII character, "email_missing" marks an account without an email address, and "not_org_member" means that the user's membership in the organization could not be confirmed. More codes may be added over time, and an unrecognized one counts as a generic failure.